**API-inserted text for async tools: where it goes and what it costs**

API-inserted text is wording that the Claude API adds by itself when async tools are in use. One kind is short text in running results (`status: "running"`) and late results (further `tool_result` blocks for the same call), and it counts toward input tokens. The other is a short paragraph that the API might add to the system prompt when the wait tool is in `tools`. That paragraph isn't counted as input tokens, though it takes up some of the context window. The application neither writes nor parses either kind.